**Unlink**, a row menu item on an OAuth app's **Overview** tab in the Claude Console, ends a user's sign-in connection in the Sign in with Claude beta. Using it takes three steps:

1. On the **User events** tab, find the user's `sub` (from their ID token claims) and copy their most recent **Connection ID**.
2. On **Overview**, find the row with that ID.
3. Select **Unlink** from the row's menu and confirm.

If the ID can't be found, ask the user to unlink on claude.ai.